**Cost goal versus spending ceiling**

A cost goal in `/claude-api hillclimb` means lowering a Claude app's cost is the target itself, which differs from capping what the eval loop spends. It can be recorded in `_state.json`:

```json
"goal": {"target": "cost_usd", "direction": "lower", "hold": ["accuracy"]}
```

The goal narrows the loop to a fixed lever order: caching health, prompt audit, a model × effort staircase walk, a prompt climb on the frozen model, a down-left re-probe, and a registered joint confirm. Pre-registered adoption gates and cost-specific stopping rules apply as well.